**Annotated listing: `pdf/extract_fields.py` and the file that calls it**

Anthropic's example PDF form Agent Skill pairs a Python script with an instruction file, `pdf/forms.md`. An Agent Skill is a set of instructions and optional files that Claude draws on when a task calls for it. Here is the script, with part of it omitted:

```python
from pypdf import PdfReader

def write_field_info(pdf_path: str, output_path: str):
    """Extract form fields from PDF and store as JSON."""
    reader = PdfReader(pdf_path)
    fields = get_fields(reader)
    with open(output_path, "w") as f:
        json.dump(fields, f)

# ... omitted ...

if __name__ == "__main__":
    if len(sys.argv) != 3:
        print(f"Usage: python {sys.argv[0]} <pdf_path> <output_json_path>")
        sys.exit(1)
    write_field_info(sys.argv[1], sys.argv[2])
```

**The function.** `write_field_info` takes two string paths. It opens the PDF through pypdf's `PdfReader`, collects the form fields and writes them out with `json.dump`.

**The entry point.** A call with the wrong argument count prints the expected `<pdf_path> <output_json_path>` and stops with exit code 1.

**The caller.** `forms.md` directs Claude to work from that file's own directory. Its first command, `python scripts/check_fillable_fields <file.pdf>`, establishes whether fillable form fields exist, and the result selects the "Fillable fields" or "Non-fillable fields" instructions. On the fillable branch comes `python ./extract_fields.py <input.pdf> <fields.json>`, whose relative path resolves to `pdf/extract_fields.py`.

**What Claude loads.** A reference in `forms.md` is enough for Claude to run the script, and the listing above need not enter the context window. Execution is the most common way to use a bundled script, and most utility scripts are best handled this way because it is more reliable and efficient.

**The slashes.** Both commands use forward slashes, as every path in a Skill should, including one authored on Windows. Unix-style paths work on every platform, whereas backslash paths produce errors on Unix systems.